Kayode Danjuma manages plugins for members on the plugins page under **Organization settings** in claude.ai. A security review asked him to enforce those toggles through Claude Code's managed plugin keys, so he went looking on that page for fields like the marketplace allowlist.

Those fields are not there. Claude Code's managed plugin keys, such as `strictKnownMarketplaces` and `enabledPlugins`, cannot be set from the claude.ai plugins page. They are delivered as managed settings: server-managed settings, an MDM policy, or a `managed-settings.json` file. The settings schema also has no dedicated key for enforcing the claude.ai toggles. Plugins that members or the organization switch on in claude.ai arrive in the Claude Code CLI as synced plugins, and synced plugins come with controls of their own, which is where Kayode should direct the reviewer.